A business reporter is chasing a story about who really controls a listed retailer. He wants to know which large funds hold it, whether executives have been buying or selling, and whether index funds own a slice.

Financial Datasets, a plugin in the Claude marketplace, covers insider and institutional ownership and index fund holdings according to its listing. Seven of its tools concern ownership:

```
get_beneficial_owners
get_beneficial_ownership
get_insider_ownership
get_insider_trades
get_institutional_holdings
get_institutional_investors
get_index_fund
```

Two are named for beneficial ownership, two for insiders (their ownership and their trades), two for institutions (holdings and investors), and one for index funds. The reporter can give Claude these tools by choosing "Add to Claude" at claude.com/marketplace/plugins/financial-datasets.